Gloria, an operations coordinator at a rehabilitation center, types questions to Claude, sometimes speaks them aloud, asks it to look things up online and has it build spreadsheets. Her employer uses Claude Enterprise, and she asks her administrator which of these habits fall within Anthropic's Business Associate Agreement (BAA).

All of them map to core chat features that are eligible. In Claude Enterprise, Chat, Voice, Web search and Research are eligible under the BAA. File creation and code execution is eligible too, with one exclusion: network access and external sites. Eligibility depends on the organization's Primary Owner having activated HIPAA compliance in the HIPAA-ready Claude Enterprise organization settings under "Data and privacy" and accepted the BAA. A standard Claude Enterprise plan includes no BAA coverage until a Primary Owner takes that action.